**Keeping a tool out of context until Claude needs it**

Tools in a Claude API request normally enter the context window right away. To hold one back until Claude finds it with the tool search tool (supported on Claude 4.5 and later models), a developer adds one key next to the tool's name, description and input schema. That key is `defer_loading`, with a true value. This Python SDK definition defers a file search tool:

```python
{
    "name": "search_files",
    "description": "Search through files in the workspace",
    "input_schema": {
        "type": "object",
        "properties": {
            "query": {"type": "string"},
            "file_types": {"type": "array", "items": {"type": "string"}},
        },
        "required": ["query"],
    },
    "defer_loading": True,
}
```